**Telling the AWS options apart before sending images to Claude**

Three platform names involve AWS, and Claude's vision feature (image input) is stable on all three. Their rules for images are not the same.

*Claude Platform on AWS* is simply stable, with no platform-specific note attached for vision.

*Amazon Bedrock* and *Amazon Bedrock (bedrock-runtime)* each carry three restrictions:

1. The image must be a base64 source, that is, encoded data embedded in the request body.
2. One image may be at most 5 MB, and the size that counts is the base64-encoded size.
3. The total request size allowed is lower.

The first restriction matters most for existing code. On the Claude API, an image hosted online can be referenced with a two-key source inside an `image` content block, without `media_type` or `data`:

```python
{
    "type": "image",
    "source": {
        "type": "url",
        "url": "https://platform.claude.com/docs/images/vision-example.jpg",
    },
}
```

Neither Bedrock platform takes this block. The same holds for `"type": "file"`, the source that points to an image uploaded through the Files API. Both have to be rewritten as `"type": "base64"`.

The second restriction affects validation logic. A check against the 5 MB cap belongs after encoding, because the limit describes the encoded image. Passing that check is not enough for a request with several images, since the lower total request size applies at the same time.

One platform outside AWS shares part of this profile. Claude Models on Google Cloud (Google managed) is also base64-only, so URL and file sources are unavailable there, and its request size limit is lower than the Claude API's.